Company data can end up in a personal Claude account when an employee links a work Slack or Gmail identity to it through a connector. Claude Enterprise organizations with a verified domain can block new connections of that kind, so that only Claude accounts inside the organization can connect supported services with an address on that domain. The block is meant to catch mistakes rather than deliberate data movement, and it depends on the service reporting the account's identity. The setting that does this is called "Restrict verified-domain connectors to your enterprise."